Append-only is the write rule for the errors sidecar, the file where a Claude eval runner logs failed attempts apart from `results.jsonl`. Resuming a run adds rows and leaves earlier ones in place, so a `(case, rep)` pair, meaning one repetition of one test case, shows up once for every attempt that failed. When that pair eventually succeeds, its row in `results.jsonl` supersedes the error rows logged before it.